An administrator at a software agency tries to move a client's Claude Workspace onto new storage and gets HTTP 400 with `storage_profile_still_required` in `error.details.error_code`. She detaches the old storage, sends the request again and sees the same code.

The Claude API's beta Update Workspace endpoint (`POST /v1/organizations/workspaces/{workspace_id}`) returns this error when the new storage is bound to a different user profile from storage the Workspace has attached, or from active or draining storage it once had for safeguards data. Safeguards data is what Anthropic's safeguards systems retain for the Workspace.

The remedy depends on what the old storage was used for. Detaching storage that the Workspace uses only for transcripts clears the error. Detaching safeguards storage does not. Her old storage held safeguards data, so she has to use a new Workspace instead.